**Reaching Model Context Protocol hosts from a Claude Code cloud session**

A Claude Code cloud session that needs a host under modelcontextprotocol.io gets there through the default allowlist, provided its cloud environment keeps **Allow package managers** checked under **Limited** network access, as a newly created environment does. The allowlist entry is the wildcard `*.modelcontextprotocol.io`, filed under the category Model Context Protocol. Where an organization has the unified HIPAA configuration applied, check the separate documentation of reachable domains for that configuration.